**Call preparation with /donor-and-funder-relations**

The `/donor-and-funder-relations` skill in Claude for Nonprofits, used in Claude Cowork, prepares a brief ahead of a call with a funder. Tell Claude who the call is with and what you want from it. Claude builds the brief from your records and from public sources. Ask Claude to tell you what it couldn't find, and track down those details yourself before the call takes place.